Picking a model and an effort setting for a commerce agent is something the commerce-architecture skill, part of the commerce-builder Claude Code plugin, tells builders to settle with their own evals. How the choice is applied in anthropics/commerce-agents depends on the path. A hosted manifest states it through `model.id` and `model.effort`. An Agent SDK runtime fills its options by copying `config.model` and `thinking_effort`.